`client.beta().messages()` is the beta endpoint of the Claude API Java SDK, and three features go through it: context editing, the MCP connector and task budgets. Its request and response types come from `com.anthropic.models.beta.messages`. The non-beta group is larger: user profiles, Agent Skills, cache diagnostics, generated files, the memory tool, programmatic tool calling, strict tool use, tool search and web search. Message requests for those use `client.messages()` with types from `com.anthropic.models.messages`.